A nonprofit's grant writer has been using an unfinished Claude feature for a month. She has a list of things that tripped her up and one idea she thinks would help, and so far she has only vented about them to coworkers.

Anthropic accepts this kind of input through its Support team. For Claude features labeled beta or research preview, which are offered before they become generally available, users can share feedback with Support, and that feedback helps inform Anthropic's decisions about the features. It matters because Anthropic iterates on these features partly based on what it hears from the people using them, and not every one becomes permanent. She should turn her list into a message to the Support team that names the feature and describes what happened.